# Schema mismatches on Claude Sonnet 5.6

Structured outputs give a JSON schema for the model's response, and strict tool use applies to tools marked `strict: true`. On Claude Sonnet 5.6, both Messages API features share a rare failure case: a response that doesn't match the schema. Such a response can carry the stop reason `schema_enforcement_failed`, which earlier Sonnet and Haiku models don't return. Amazon Bedrock signals the mismatch with an error in place of the stop reason. The correct handling of the stop reason is to throw the response away and retry a limited number of times.

One cause lies in the schema. Suppose an extraction schema requires a due date and a document has none. Claude Sonnet 5.6 can then fabricate a date or fail to match the schema. Telling it in the prompt to write `null` isn't enough. The schema has to allow the value, for instance through a `{"type": "null"}` branch in `anyOf`.

Token limits need attention as well. A response from Claude Sonnet 5.6 can consume more output tokens than it returns, so `max_tokens` should be about twice the expected output, counting thinking.

Reading the result begins with the stop reason:

| Stop reason | Action |
|---|---|
| `end_turn` | Use the JSON output |
| `tool_use` | Run the tool calls |
| `schema_enforcement_failed` | Discard and retry, with a cap |

A JSON output is usable only at `end_turn`, and tool calls should run only at `tool_use`. The JSON to parse is in the last `text` block, because an earlier one can contain unfinished JSON. Fields might not appear in the schema's order, so code looks values up by key.